# Decision Guide: Picking a Component in the Privacy Legal Plugin

The Claude marketplace listing for the Privacy Legal plugin names six components. They are cold-start-interview, customize, dpa-review, dsar-response, matter-workspace and pia-generation. In these names, DPA stands for Data Processing Agreement, DSAR for Data Subject Access Request and PIA for Privacy Impact Assessment. The questions below cover two choices: handling an incoming request, and changing the plugin's profile of your practice.

**Has a Data Subject Access Request arrived?** Choose dsar-response. It walks through the request and drafts the response.

**Is the request for deletion, portability or correction instead?** The answer is still dsar-response, which handles these three request types along with access requests. Its walkthrough includes verifying identity, locating the data system by system and assessing exemptions.

**Does one item in your privacy practice profile need an update?** Choose customize. It offers guided customization, and its purpose is to let you change one thing without re-running the entire cold-start interview.

**What counts as an adjustable item?** The listing's examples for customize include three:

- risk posture
- escalation contacts
- the DPA playbook

A user whose escalation contacts have changed, for instance, can edit them through customize and leave the interview alone.